**`/desktop`, `claude --desktop` and Claude Desktop connectors on cloud providers**

`/desktop` and `claude --desktop` arrived on Amazon Bedrock, Google Cloud, Microsoft Foundry and LLM gateways in Claude Code 2.1.359 (January 5, 2027). They applied where Claude Desktop was on the same computer and used the same provider account as Claude Code.

```
claude --desktop
```

That release also brought the connectors an organization had set up in Claude Desktop into Claude Code on those four kinds of provider, again on the condition that both apps used the same provider account.